A 400 returned to sandbox code that uses the session's own organization's key can mean that the request itself is restricted. In Claude Managed Agents (beta), from December 14, 2026 and in stages, `limited` cloud sandboxes reject a group of calls regardless of key ownership, with another organization's key seeing 400 or 403 instead. That group includes create and update requests for agents, sessions, environments and deployments, along with requests that run a deployment or unpause one.